**Two ways to change an MCP tunnel on one Docker Compose host**

An MCP tunnel in Claude Enterprise that is installed with Docker Compose runs a proxy container (`mcp-proxy`) and a tunnel client container (`tunnel-client`). The ordinary way to roll out a configuration edit recreates both containers. During that deploy the host accepts no new requests until the open calls finish and the replacement tunnel client connects, so members see a gap in service.

The no-gap method overlaps the old and new containers instead. From the same deployment directory, the operator brings up a second Compose project, confirms that it works, and only afterward stops the first one. The overlap begins when the second project's tunnel client connects. From that moment, a member's call can land on either the old project or the new one.

The procedure has five steps in a fixed order:

1. Make the change.
2. Start the new proxy.
3. Start the new tunnel client.
4. Test the new project.
5. Stop the first project.

All five run in a single shell opened in the install's deployment directory. The commands set two shell variables, `OLD` and `NEW`, that hold the project names, and later steps read them.

Step 1 depends on the kind of change. A configuration edit goes into the files under `config/`. A move to new images does not begin here: it begins with the "Upgrade to a new release" procedure, which sets the images and then hands over to these steps.